Code execution costs are reported by the cost endpoint of the legacy Usage and Cost API for Claude Console organizations. In the response from `/v1/organizations/cost_report`, they are grouped under `Code Execution Usage` in the description field. The usage endpoint, `/v1/organizations/usage_report/messages`, does not include code execution. This request, sent with an Admin API key, groups costs by description:

```bash
curl "https://api.anthropic.com/v1/organizations/cost_report?\
starting_at=2025-01-01T00:00:00Z&\
ending_at=2025-01-31T00:00:00Z&\
group_by[]=description" \
  -H "anthropic-version: 2026-10-21" \
  -H "x-api-key: $ANTHROPIC_ADMIN_KEY"
```